**Skipping the wait or disabling retries for a Claude Code goal**

After a failure leaves a `/goal` paused or counting down to a retry, you don't have to wait: any message you send begins the next turn right away. You may prefer that Claude Code never retry the goal by itself. That option has a side effect, because check-ins on long-running background work are turned off along with the retries. Both stop when you give the value `0` to `CLAUDE_CODE_GOAL_CHECKIN_MINUTES`.